**Timeline: one matter from intake to closure in the Litigation Counsel Plugin**

This sequence follows a sample matter through the `matters/` folder of `litigation-legal`, the Litigation Counsel Plugin in anthropics/claude-for-legal.

**Naming.** The matter needs a slug, the identifier that also serves as its exact folder name. The convention is lowercase words, hyphens and a final year, as in the sample `acme-v-us-2026`. Because the year is part of the name, the slug stays stable if a similar matter comes up later.

**Intake.** The `/matter-intake` command writes `matter.md`, the narrative file, and seeds `history.md`, the event log, both inside `matters/acme-v-us-2026/`.

**Active life.** As events occur, `/matter-update` appends to `history.md`. That log is append-only in practice, and earlier entries stand as record. When counsel's theory or the posture of the matter shifts, counsel can edit `matter.md` directly to add those notes.

**Closure.** Running `/matter-close` appends to `matter.md` and adds to `history.md` as well.

**After closure.** The closed matter remains in `matters/`. The plugin's `matters/_README.md` says not to delete closed matters and calls them "the training set for portfolio judgment." What changes is visibility in rollups, the portfolio status summaries. By default `/portfolio-status` filters the closed matter out of active rollups. Adding a flag brings it back:

```
/portfolio-status --all
```